**Q: Say attribution gives me 250 organizations to save. Common Room's roi-attribution skill can't add them all in one call, right?**

Right. After creating the segment with `commonroom_create_segment`, the roi-attribution skill in Common Room's partner-built plugin has Claude add organizations using `commonroom_update_object`, with up to 100 organizations per call. A list of 250 therefore needs at least three calls, for example 100, 100 and 50. A list of 100 or fewer fits in a single call. The segment is created with no filter, and these `commonroom_update_object` calls are the way the skill puts the attributed accounts' organizations into it.